After moving his one-person video editing business to a new workspace, Tomasz sees that his Claude Max subscription still carries the old location. He wants upcoming charges to reflect where he works now.

On Claude Max, as on Claude Pro and self-serve Team plans, the billing address follows the billing address of the payment method, so the fix goes through the payment method. The steps are short:

1. Open Settings > Billing.
2. Find the current payment method.
3. Click "Update" to the right of it.

The billing address determines how taxes are calculated on Claude purchases, and it should represent the primary place of business receiving the product, which for Tomasz is the new workspace. These steps are specific to Pro, Max and self-serve Team plans. Sales-assisted Team and Enterprise plans edit the address under Settings > Billing > Billing Addresses instead.